An M&A counsel rushed through setup, gave a few vague answers, and had no sample documents on hand. She wants to know what is missing and what she can use today.

The closing summary of the cold-start-interview skill (corporate-legal plugin, Anthropic's claude-for-legal repository) tells her. It lists the active modules and flags thin or ambiguous answers worth revisiting. If M&A is active and no seed documents were provided, it asks for her diligence request list and a prior issues memo, which are used to update the diligence structure and memo format sections.

For M&A users the summary also says what to run when a deal comes in, to set up deal-specific context on top of the house approach:

```
/corporate-legal:cold-start-interview --new-deal
```

It names the M&A skills available now: diligence extraction, deal team summaries, material contracts schedule, closing checklist and post-closing integration.